Behind one gateway, a marina-management vendor runs several tenants. A customer's developer hoped to steer Claude's calls by attaching a `Host` header and a `Proxy-Authorization` header to the stored login. He also listed both `X-Api-Key` and `x-api-key`, to be safe.

A Claude Tag `bearer` credential, which adds HTTP headers to Claude's requests, allows none of that. The Claude Tag API (beta, available only to Claude Enterprise organizations) ignores case in header names, so the two spellings count as a repeat, and a credential can't repeat a name.

Some headers are off limits entirely: `Connection`, `Content-Length`, `Host`, `Keep-Alive`, `TE`, `Trailer`, `Transfer-Encoding`, `Upgrade`, and anything starting with `Proxy-`. That rules out his `Host` and `Proxy-Authorization` entries. Since the API stores nothing when it refuses a field, he needs to resend with one `X-Api-Key` entry and without the blocked headers.